A user who asks only for a "promo video", an "ad video" or a "UGC video" could mean a script-driven creator clip with voice, or a motion-only piece with text added afterwards. Both are legitimate formats, so the choice is put to the user as two structured options: spoken, accompanied by a draft 4-8 word hook, or silent plus post-overlay text. One option carries Claude's recommendation, based on the brief. This question, asked through the `AskUserQuestion` tool, is required by the `quickdesign` skill in anthropics/claude-plugins-community, which teaches Claude to generate media with the QuickDesign CLI.